Microsoft Foundry offers Claude's multilingual support, the ability to work with text in many languages, through the Messages API for all models. Three other platforms share that arrangement: Amazon Bedrock, Amazon Bedrock (bedrock-runtime), and Claude Models on Google Cloud (Google managed). For these four, the Messages API is the only API with an availability entry; Managed Agents does not appear for any of them.